Before launch, a developer of a museum audio-guide assistant starts typing a price for every model into the settings file of a self-hosted Claude Managed Agents server, assuming that session costs can't be computed otherwise. Only one model actually needs a different rate.

Most of that typing is unnecessary. The default of `pricing.models` is Anthropic's list prices as of the server's release, so known models are priced even when no entries are written. Adding an entry for one model changes that model alone, and each model left out stays at its default.

The setting maps a model ID to two values, `input` and `output`, both in US dollars per million tokens and both written in quotes. It can be set only in the settings file. The defaults reflect list prices as of the release that the server runs.